**Approving messages before they leave your machine in Claude Code**

By default, a `SendMessage` from Claude to one of your Claude Code sessions on another machine goes out without a cross-machine approval step. On v2.1.224 or later you can insist on approving each such message yourself, and running in `bypassPermissions` mode does not suppress the prompt. Add this to settings.json to turn on the check, which is the `isolatePeerMachines` setting:

```json
{ "isolatePeerMachines": true }
```